**Do I need a browser to give Claude live web content?**

*Last I heard, getting current web content into the Claude API meant driving a browser myself. Still the case?*

Not for reading. Two server tools cover that, and both run on Anthropic's infrastructure with no handler code on your side. Web search finds information beyond the knowledge cutoff and cites its sources. Web fetch retrieves the full content of specified webpages and PDF documents. Web search in the Python SDK:

```python
client = anthropic.Anthropic()
response = client.messages.create(
    model="claude-opus-5-6",
    max_tokens=4096,
    tools=[{"type": "web_search_20260209", "name": "web_search"}],
    messages=[{"role": "user", "content": "What is the latest on the Mars rover?"}],
)
```

When Claude must navigate, read, and interact with webpages in your own browser environment, pick the browser use tool. That one is a client tool, so your application runs its calls.